At least 128 bits of cryptographically secure entropy, no predictable inputs and a bounded lifetime are the standard practice for password-reset tokens and "anyone with the link" share URLs. The same rules suit a state handle issued by a Model Context Protocol (MCP) server without authentication, where possession is all the server can check. Whoever obtains the handle can use it until it expires, so the lifetime should be chosen with that in mind. SEP-2567, created on 2026-03-11, gives this guidance for unauthenticated servers.